One added sentence in the user message, "Use the get_weather tool.", does the steering that a forced tool choice did on a model such as Claude Sonnet 5. Claude Sonnet 5.6 returns a 400 error for `tool_choice={"type": "tool", "name": "get_weather"}`, so the migrated Python request uses strict tools from your `tools` list and an automatic choice:

```python
client.messages.create(
    model="claude-sonnet-5-6",
    max_tokens=1024,
    tools=[{**tool, "strict": True} for tool in tools],
    tool_choice={"type": "auto"},
    messages=[{"role": "user", "content": "What's the weather in Paris? Use the get_weather tool."}],
)
```

Without an effort level and space for thinking, a response might stop short of calling the tool, so add both alongside `tool_choice={"type": "auto"}`.